Session-scoped file listing needs the Claude Managed Agents beta header however it is called, including from a terminal. Raw HTTP sends `anthropic-beta: managed-agents-2026-04-01`, and Anthropic SDK code passes `betas: ["managed-agents-2026-04-01"]`. In the `ant` CLI, the counterpart is the flag `--beta managed-agents-2026-04-01`, added to `ant beta:files list --scope-id`, as in this example where `$SID` is the session ID:

```bash
ant beta:files list --beta managed-agents-2026-04-01 --scope-id "$SID"
```